A timeline view of a Claude Managed Agents session might label each entry with the moment its processing completed. The stream supplies that value, since each event it carries includes a field set when processing finishes, formatted as ISO 8601. Code should allow for a `null` there on client-sent `user.message` and `user.interrupt` events that are still queued. The field is named `processed_at`.